**Troubleshooting a lead-and-helpers Claude team with a shared clock**

These entries cover the Python code in the Claude Cookbook notebook "Multi-agent teams under latency pressure and budgets" (September 18, 2026), which uses the Messages API and defaults to `claude-fable-5-1`. `run_team` runs the team, and `result` is the dict it returns.

**Fewer helpers started than the lead asked for.**
The `create_subagents` tool handler lets no more than `MAX_HELPERS` helpers run at the same time. Finished helpers free their slots. Surplus briefs are not spawned, and the lead learns this from the tool result:

```python
note = f" ({held} not spawned: at most {MAX_HELPERS} helpers at once)" if held else ""
return f"spawned: {spawned}{note}"
```

**A helper never delivered its report.**
It may still have been working when the lead finished. As soon as the lead answers or fails, a `finally` block in `run_team` cancels all helper tasks and the progress task, then waits with `asyncio.gather(progress, *helpers.values(), return_exceptions=True)`. This is intended, because the remaining work is no longer needed.

**No progress lines appear.**
Check `PROGRESS_EVERY`, since `None` or `0` switches them off. Otherwise `report_progress` prints, at that interval in seconds, the elapsed time, the count of "active" or "waiting" agents and the total task-tool calls.

**It is unclear whether agents saw the clock.**
Call `show_clock_lines(result)`, which reads the run's log and prints each agent's clock lines, such as `[elapsed 4s]`, in order. The message "No agent was shown a clock in this run." is expected from plain `run_team(question)`, which uses no clock. Pass `latency_pressure=True` or `latency_budget_seconds=N` to turn it on.

**It is unclear whether pressure was applied.**
`show_first_prompts(result)` prints the first message sent to the lead and to the first helper, plus the clock line after each. With pressure on, the time-matters sentence closes both messages.